Two colleagues share a video assistant built with the Claude API. Jonas wants a Python video made and posted with no discussion. Leila wants to see the look before anything is produced. Their developer fears that this means building two products.

One agent can serve both, provided its tools are combinable. An agent is Claude given a goal and tools that it arranges itself. This one has `bash` (FFMPEG for video processing), `generate_image` (images from prompts), `text_to_speech` (text to audio) and `post_media` (uploads to social platforms).

For Jonas, the tool set supports a simple flow: create the video and post it. For Leila, the same tools enable an interactive experience, where the agent might generate a sample image first, ask whether it works, get her approval, and then proceed with creating the video.